**I left prompts and responses unticked but turned on raw API bodies for our collector. So no prompt text from Claude Code reaches it, right?**

It does reach it. Raw API bodies hold the full requests and responses, so they include prompts, responses, and tool content even when you didn't select those items.

In the Enterprise Admin Console, **Content capture** controls which content Claude Code in the terminal sends to the OpenTelemetry collector that you set in **OTLP endpoint**. The choices are prompts, responses, tool details, tool content, and raw API bodies, and each goes only if you select it. One more link exists between them: selecting prompts makes responses go too. To keep prompt text out of the collector, leave both prompts and raw API bodies unselected.